**Q: My understanding of routing with Claude is that the request fans out to all my pipelines and I keep the best result. Is that right?**

That isn't how a routing workflow operates. The user's input goes to only one specialized pipeline, not all of them. A router first categorizes the request with a Claude call, and the category determines the single pipeline that receives it.

Sending input down one path lets each pipeline be highly optimized for its specific use case. A pipeline can have its own workflow, its own prompts or its own tools. In a video script app, for example, an educational topic goes to the educational prompt template alone, while the comedy and review templates never see it.